A payments startup's nightly job rechecks a Claude plugin only when its modification time has moved. One plugin's scan result turned bad overnight, and the job never noticed.

In the Plugins API for Claude Enterprise organizations, `updated_at` normally reveals new content or a new served version, the version members receive. It has gaps, though. A change to `content_scan` alone, such as a verdict arriving later, leaves `updated_at` where it was.

Waiting versions are another gap. Such a version moves `updated_at` at the moment it becomes the served version, but not necessarily when it is stored. To spot one, save each plugin's `latest_version_id`, the ID of its newest version, and compare it with the value from the previous run. The job should also read `content_scan` for every plugin in `GET /v1/organizations/plugins?limit=100` each night, whatever the timestamp says.